Before a small creative agency adopts a new add-on for Claude, its operations lead wants to write down exactly what comes in the package and which outside address it talks to.

For the Krea plugin in the Claude marketplace, the "What's included" list answers both questions. It has five entries. One is a connector named Krea, which connects to `api.krea.ai`. The other four are skills, each with its own description of when to use it:

- `faceless-video` creates multi-scene, narrator-led faceless videos.
- `krea-generate` gives model recommendations and prompting guides.
- `krea-marketing` handles marketing and paid-social creative.
- `krea-motion` covers product, brand, and marketing motion.

His note can therefore read: one connector, reaching `api.krea.ai`, plus four skills.